**What comes back if safeguards stop the compaction summary from being written?**

*I'm mapping failure paths for a Java service that uses `pause_after_compaction`. What does a blocked summary look like?*

The API still pauses. In threshold compaction for the Claude Messages API (beta header `compact-2026-01-12`, edit type `compact_20260112`), a summary of older context normally arrives in a `compaction` block. If safeguards block that summary while `pause_after_compaction` is on, the block has no summary content. Its `content` is `null`, which Java shows as `Optional.empty()`.

The stop reason in this case is `refusal`, not `compaction`. The `stop_details` field gives the policy category, if there is one. Java and PHP call that field `stopDetails`, while C# and Go use `StopDetails`. Since you have no summary to continue from, keep the original messages for the next request.